A mobile dog groomer knows that working for herself brings an extra tax, and she wants to see the arithmetic. The tax-season-organizer skill in Anthropic's Small Business plugin shows it in the self-employment tax (SE tax) section of its quarterly estimated tax summary.

The skill starts from annualized net profit, meaning the full-year estimate projected from year-to-date profit, and not from the year-to-date figure itself. It multiplies that amount by 92.35% and then by 15.3%. It also shows the deductible half of the SE tax.

Suppose her annualized net profit is USD 80,000. Multiplying by 92.35% gives USD 73,880, and multiplying that by 15.3% gives USD 11,303.64 in SE tax. The deductible half is USD 5,651.82. The summary is prepared for her accountant's review, and the plugin states that it does not provide tax advice.